**Q: I heard the Common Room plugin can still research a company we've never had in our workspace. Is that true?**

It is. When neither an exact nor a partial match turns up an Organization in your Common Room workspace, the account-research skill treats the company as not in the workspace and tells Claude to look it up in Prospector instead of stopping. Prospector holds only companies that aren't in your workspace, and reading it adds nothing to the workspace.

The Prospector lookup runs on the company's domain. If you gave only a company name, Claude is instructed to ask you for the domain. Prospector has no signals, scores or activity, and the skill tells Claude not to infer any.